Finding the model that finished a streamed answer takes a later event when a refusal interrupted the stream midway. With server-side fallback (beta) on the Claude API, a fallback model took over at that point, and the opening `message_start` event still reflects the first attempt. So do the values taken from it: `usage.speed`, `usage.service_tier` and `usage.inference_geo`. Two places hold the finishing model's name: the `fallback_message` entry in the final `message_delta`, and the last `fallback` block's `to.model`.